**One rule to block an MCP server's tools and skills together in Claude Code?**

Add the server's bare rule name to `deny`. For an MCP (Model Context Protocol) server named `docs`, the permission rule is:

```text
mcp__docs
```

With that in `deny`, Claude Code blocks both the tools and the skills that `docs` provides. By comparison, denying `Skill(mcp__docs__*)` is the rule for blocking the server's skills. You can add rules by running `/permissions` in the terminal.

The `mcp__docs` rule doesn't cut the server off completely, because normal resource reads from `docs` are still allowed. Blocking those takes a separate deny rule for `ReadMcpResourceTool`, which applies to every server.